**Preparing payroll from a spreadsheet or a photo**

A crew whose hours exist only in a spreadsheet, a CSV file or a photo of a paper timesheet can still have payroll prepared and checked. No link to Gusto or QuickBooks Payroll is required. The end product is a validated run sheet, which the owner types into whatever payroll provider the business uses, and that result is regarded as a finished job. This upload route is fully supported by payroll-prep, part of the small-business plugin from Anthropic.